Using your own encryption key is optional in Enterprise Frontier Safeguards, a beta on Claude Platform on AWS; without one, a workspace uses an Anthropic-managed key. If you do select your key under **Encryption key**, a permanent step that also turns off some features, the IAM principal doing so needs more than its `aws-external-anthropic` and STS actions. It must also hold the KMS permissions for that key.